# Self-check quiz: which Claude Tag value applies?

Test yourself on the Claude Tag API, a beta for Claude Enterprise organizations only. A "level" is a place where a setting can be stored. From nearest to broadest, the levels are the channel, its workspace and the organization's Slack defaults. Assume ordinary channels, not code channels or channels shared across an Enterprise Grid.

**1. No level stores `enabled`. Is Claude on?**
Yes. This boolean controls whether Claude is on, and it is `true` when nothing sets it.

**2. The workspace stores `enabled` as `false` and `model` as `opus`. The channel stores only `enabled` as `true`. What applies?**
Claude is on, and the model is `opus`. Each setting is inherited on its own, so overriding one leaves the others following their own path.

**3. No level sets `model`. Is that an error?**
No. The value is `null`, which means the product's default model. When levels do set it, the nearest one wins, and it serves as the default for both new and running sessions.

**4. May `model` hold something other than an exact model ID?**
Yes. A model line such as `opus` is accepted. Either kind must be usable by your organization with Claude Tag and be at most 128 characters.

**5. A Slack guest joins a channel, and no guest policy is stored anywhere. Which policy applies?**
This one:

```json
{"type": "restrict"}
```

The `guest_policy` setting governs what Claude does while a guest is in the channel, and otherwise comes from the nearest level.

**6. A channel stores no `reply_mode`. Which level supplies it?**
None does. The reply mode, which controls how Claude takes part in the channel, uses only the channel's own value, so it is `null` here.